**Q: What does Anthropic's healthcare fraud-detection skill mean by "the inviolable line"?**

It is the rule that limits what the model may assert in the fraud-detection skill of the `anthropics/healthcare` repository. The model adjudicates, explores and narrates freely. But, in the skill's words, "any dollar or rule allegation must trace to a detect-stage deterministic recompute". Detect is the first of the workflow's three stages (Detect, Adjudicate, Synthesize) and makes no model calls. The recompute is done by the gate in `scripts/gate.js`. So an exposure figure, or a claim that a provider broke a public billing rule, has to lead back to that deterministic computation.